The Bundle plugins response in the Claude Tag API has three fields. `type` is `bundle_plugins`, `bundle_id` identifies the Claude Tag Bundle (which gives Claude tools in Slack) with an ID beginning `capp_`, and `plugin_ids` is an array of IDs that each begin `plugin_`. The API is in beta and available only to Claude Enterprise organizations.

```json
{
  "type": "bundle_plugins",
  "bundle_id": "capp_011CZkZjLP1cWxj5EtMmdgbq",
  "plugin_ids": ["plugin_01Hq3vX8kZcN2mB7pR4tY9wL"]
}
```